While reviewing an admin script for his law firm's Claude Enterprise organization, Viktor finds a beta header on the call that changes who gets a Plugin. He'd like to drop it and asks whether the request will still work.

It will, on one condition. The Plugins API's Set Plugin Installation Setting endpoint (`POST /v1/organizations/plugins/{plugin_id}/installation_settings/{target}`) accepts this header but doesn't require it:

```
anthropic-beta: ce-plugins-2026-09-01
```

A request that leaves it out has to send `anthropic-version` instead, for example:

```
anthropic-version: 2026-10-21
```

Viktor therefore has two valid choices. He can keep the beta header in place, or he can remove it after making sure that `anthropic-version` is on the request. Deleting the beta header from a request that lacks `anthropic-version` is the combination to avoid.